Access to Anthropic's Claude is not limited to Chat at claude.ai, the desktop app Claude Desktop, and the mobile apps Claude for iOS and Claude for Android. A person looking for an application programming interface (API) to Claude needs a fifth interface that stands apart from those four. Its name is the Claude Console / API, which groups the Console and the API under one entry.